**Q: I put `outputStyle: "Explanatory"` directly in my `query()` options in the TypeScript Agent SDK, right next to `systemPrompt`. That's where it goes, right?**

No, it goes one level deeper. In the TypeScript Claude Agent SDK, `outputStyle` is not a top-level `Options` field. Place it inside the inline `settings` object that you pass to `query()`:

```typescript
const options = { settings: { outputStyle: "Explanatory" } };
```

Alternatively, point `settings` at a settings file that sets `outputStyle`. Either form activates the output style, meaning the saved instructions that change Claude's role, tone, and output format. Output styles are loaded when your options include `settingSources: ['user']` or `settingSources: ['project']`.